The Amazon Bedrock model access page in the AWS console is where to find the access criteria for four Claude models that `bedrock-mantle` serves without an Open mark. Three of them are the 5.5 models: Claude Opus 5.5 (`anthropic.claude-opus-5-5`), Claude Sonnet 5.5 (`anthropic.claude-sonnet-5-5`) and Claude Haiku 5.5 (`anthropic.claude-haiku-5-5`). The fourth is Claude Opus 5 (`anthropic.claude-opus-5`). Open is the status of models available to all Amazon Bedrock customers, and Amazon Bedrock sets the criteria model by model.